**Validating OAuth access for MCP after storing it**

Having saved an MCP OAuth credential in a vault, a developer on Claude Managed Agents (beta) can ask the API to validate it. The request is a `POST`, aimed at that credential's own URL with one more segment on the end:

```
POST /v1/vaults/{vault_id}/credentials/{credential_id}/mcp_oauth_validate
```

This operation is McpOauthValidate. It is one of seven credential operations and is specific to MCP OAuth credentials, the auto-refreshing form of MCP credential that a vault stores.